Append-only history, where new turns are added and earlier content stays as sent, should be in place before Messages API code switches to Claude Sonnet 5.6. That model runs a prefix check: when a thinking block comes back, nothing before it may have changed, or the request gets a 400 error by default. Success on the current model is no guarantee. Claude Sonnet 5, Sonnet 4.6, Sonnet 4.5, Sonnet 4 and Haiku 4.5 never run the check, while Claude Sonnet 5.5 and Haiku 5.5 might accept the same request.